**Checking that Claude can see and query BigQuery in a channel**

Two questions matter after an admin connects BigQuery to Claude Tag: is the connection live, and does a query actually run? Posting `@Claude what can you access from this channel?` in a new thread, in a channel that has the connector on, answers the first, since BigQuery is listed once live. Following with `@Claude how many rows are in <dataset>.<table>?` on a dataset that was granted answers the second. Together they verify the Claude Tag BigQuery connector.